**Code review: a PDF question helper for the Claude API (Python)**

A developer submitted this function, which uses the Anthropic Python SDK to ask `claude-sonnet-5-5` about a PDF.

```python
def ask_pdf(client, file_name, prompt):
    with open(file_name, "rb") as pdf_file:
        binary_data = pdf_file.read()
    messages = [{"role": "user", "content": [
        {"type": "document", "source": {"type": "base64", "media_type": "application/pdf", "data": binary_data}},
        {"type": "text", "text": prompt}
    ]}]
    response = client.messages.create(model="claude-sonnet-5-5", max_tokens=4096, messages=messages)
    return response.content[0].text
```

**Keep as written.** Reading the file with `open(file_name, "rb")` is correct. So is the outline of the document block, the content block that carries the PDF: type `document`, with a `source` holding type `base64`, media type `application/pdf` and `data`. The `client.messages.create` call with a model, `max_tokens=4096` and `messages` matches the call in the Claude Cookbook PDF notebook of August 15, 2023.

**Fix 1: the data is never encoded.** The function puts raw bytes in `data`. That notebook gives base64-encoded bytes as the required format for the PDF document block. Encode with `base64.standard_b64encode`, then call `.decode("utf-8")` to get a string.

**Fix 2: the reply is read by position.** A Claude API response can begin with a thinking block, in which case `content[0]` is not the text answer. Look for the block whose type is `text` instead.

The revised function:

```python
import base64

def ask_pdf(client, file_name, prompt):
    with open(file_name, "rb") as pdf_file:
        binary_data = pdf_file.read()
    base64_string = base64.standard_b64encode(binary_data).decode("utf-8")
    messages = [{"role": "user", "content": [
        {"type": "document", "source": {"type": "base64", "media_type": "application/pdf", "data": base64_string}},
        {"type": "text", "text": prompt}
    ]}]
    response = client.messages.create(model="claude-sonnet-5-5", max_tokens=4096, messages=messages)
    return next(block.text for block in response.content if block.type == "text")
```